**Gluing a region name onto every query**

A farm equipment auction finder serves buyers in the central United States. Its developer appends "USA Midwest" to each question in the hope of getting nearby sales.

Claude Managed Agents (beta header `managed-agents-2026-04-01`) has a setting that localizes search results: `user_location` on the `web_search` entry of the agent toolset. The object has the same fields as the `user_location` parameter of the Messages API. As a Python config entry:

```python
{
    "name": "web_search",
    "user_location": {
        "type": "approximate",
        "country": "US",
        "timezone": "America/Chicago",
    },
}
```

Two values are checked. The `timezone` must be a valid IANA time zone name, so a label like "Central Time" cannot stand in for `America/Chicago`. The `country` must be one the search provider supports, and otherwise the rejection message ends in `user_location.country: not a country the search provider supports`. The setting does not apply to `web_fetch`.